The operations manager at a growing advisory firm has been asked to bring in new technology. Her advisors have told her they will resist anything that means leaving the software they know.

Schwab's statement on Anthropic's Claude for Financial Advisors page speaks to this concern. Schwab said that its collaboration with Anthropic reflects its commitment to helping registered investment advisors (RIAs) "leverage innovation within the tools they already use." According to Schwab, this makes it easier for RIAs to serve clients, scale their practices and grow with confidence.

Schwab also explained the view behind the collaboration. In its words, "The future of advisor technology will be defined by how well firms can connect trusted data, powerful intelligence, and everyday workflows." For the manager, the relevant point is where Schwab places the innovation: inside the tools an RIA already works in.